The unification of Claude Cowork and chat was announced as a staged rollout. Anthropic said in its changelog that Pro, Max, and Ultra plans would receive it first, on web, desktop, and mobile, over the weeks following the announcement. Team and Free plans were to follow. The change makes everything Cowork does available from any Claude conversation.